**How long does Anthropic keep the files that Claude writes with the memory tool? I can't find an expiry setting.**

Retention of those files is your decision. The memory tool uses client-side storage: Claude only requests operations on files under `/memories`, and your application runs them on your own infrastructure. You control where the data is stored, how it is stored, and how long it stays.

Expiry therefore belongs in your own code. The recommended practice is to periodically delete memory files that haven't been accessed in a long time. It also helps to track file sizes and cap how large a memory file can grow.